A grant-writing tool needs two graded deliverables from one agent session: a project narrative and then a budget spreadsheet. The developer's first plan is to submit both targets together.

A session in Claude Managed Agents (beta, header `managed-agents-2026-04-01`) supports one outcome at a time, an outcome being a described result plus the rubric a grader scores it by. Sequencing is the supported route. The app defines the narrative, waits for that outcome's terminal `span.outcome_evaluation_end` event, and then sends another `user.define_outcome`. A `needs_revision` result is not the cue, since the agent is starting another cycle.

The second send in the Python SDK:

```python
client.beta.sessions.events.send(
    session_id=session.id,
    events=[
        {
            "type": "user.define_outcome",
            "description": "Build the grant budget in .xlsx",
            "rubric": {
                "type": "text",
                "content": "- Staff and equipment costs are on separate sheets",
            },
        }
    ],
)
```